**Q: Hoping to finish an MCP tunnel setup entirely in the browser this afternoon. Is it all point-and-click in the Claude Console?**

Only half of it. An MCP tunnels deployment (research preview on Claude Platform) has a Console side and a network side. In the Claude Console you create the tunnel, register your CA certificate, retrieve the tunnel token, and attach the upstream MCP servers, meaning the servers in your private network that the tunnel routes to, to an agent. The other half happens in your own infrastructure: you run the tunnel stack inside your network, deployed with either Helm or Docker Compose. With programmatic access, that stack fetches the token and registers the CA for you, but you still have to deploy it.